`lead-finder` handles Step 2 of the grow-pipeline skill in Anthropic's Small Business plugin. It derives the ideal customer profile from who actually pays and never asks the owner to describe it in the abstract. The inputs are the real customer base, taken from QuickBooks, HubSpot or an uploaded CSV, along with the market read from Step 1. It returns 40 to 60 ranked companies. Each has a named person, a reason to call and a fit-signal-reachability score, and any contact that was inferred is marked as inferred.